An operations manager at a law practice sees lawyers spending hours on reminders and status notes. She asks how a firm built for speed divides that work with an AI.

Moritz, an AI-native law firm, appears in the Claude Tag guide for startups (November 13, 2026). It promises same-day turnaround on contracts, against what Moritz cites as an industry standard of at least three weeks. Everything around the legal work, from intake and quoting to staffing and follow-up, lives in Slack, with a thread per matter and a channel per client.

Claude Tag, which is Claude added to Slack channels, handles the administrative work around a case, such as follow-up questions, reminders and status updates. The guide says the time saved goes back to legal work. It also states a limit: at Moritz, Claude Tag can't access client documents or privileged conversations with Moritz's lawyers.